**No Zod, no Valibot, just a plain JSON Schema object. How do I make Claude's answer follow it from TypeScript?**

The Anthropic TypeScript SDK has a helper for exactly this: `jsonSchemaOutputFormat`, imported from `@anthropic-ai/sdk/helpers/json-schema`. Declare the schema `as const`, put the format in `output_config`, and call `client.messages.parse()`:

```ts
import { jsonSchemaOutputFormat } from '@anthropic-ai/sdk/helpers/json-schema';
import Anthropic from '@anthropic-ai/sdk';

const client = new Anthropic();

const NumbersResponse = {
  type: 'object',
  properties: {
    primes: { type: 'array', items: { type: 'number' } },
  },
  required: ['primes'],
} as const;

const message = await client.messages.parse({
  model: 'claude-sonnet-5-6',
  max_tokens: 1024,
  messages: [{ role: 'user', content: 'What are the first 3 prime numbers?' }],
  output_config: {
    format: jsonSchemaOutputFormat(NumbersResponse),
  },
});

console.log(message.parsed_output?.primes); // [2, 3, 5]
```

Read the parsed result from `message.parsed_output`. No schema library has to be installed for this route.